**Connecting basic-host to the MCP App server you are developing**

To try your own Model Context Protocol server in basic-host, the MCP Apps test host from the `ext-apps` repository, give it the server's address at launch. Write the address inside a JSON array, for example `["http://localhost:3001/mcp"]`, and set that array as the `SERVERS` environment variable on the line that starts the host. In Windows PowerShell the line is:

```powershell
$env:SERVERS='["http://localhost:3001/mcp"]'; npm start
```

The macOS/Linux form is:

```bash
SERVERS='["http://localhost:3001/mcp"]' npm start
```